**The Files API for image-heavy conversations**

The Files API keeps Claude API request payloads small regardless of how long the conversation history becomes, which makes it useful for conversations that accumulate many large images. One such case is the Claude Cookbook zoom tool, where each magnified crop is a tool result that remains in the conversation while the request as a whole must stay within the API's 32 MB size limit.